**Q: Can I build a list of active artifact connector shares by taking all the "created" compliance events and subtracting the "revoked" ones?**

Not reliably. A share of a connector (MCP server) on an artifact can stop working, for a time or for good, without any `claude_artifact_connector_share_revoked` activity appearing in the Compliance API's `GET /v1/compliance/activities` feed. Examples include:

- The artifact is deleted (see `claude_published_artifact_deleted`).
- The member removes the connector, or their account is removed.
- The sharing member has not opened the artifact for a long time.
- The sharing member no longer has direct access to the artifact.
- An administrator turns Live sharing off.

Subtracting revocations from `claude_artifact_connector_share_created` activities can therefore leave you counting shares that no longer run.